**Editing a slide deck from another session**

*I built a slide deck in one session yesterday. A colleague says a chat can only touch what it made itself. True? We use Claude Desktop on third-party (3P).*

That was true before Claude Desktop 20.3155.0, when Claude in a chat reached only the artifacts that the same chat made. In 20.3155.0 or later, Claude in a chat can find, open, and change live artifacts, designs, and slide decks that other sessions made on the device. It makes most of those changes without asking, but it asks first in cases such as a live artifact that can use connectors.

A task is the other route: in a task, Claude can also find, open, and change those items from other sessions.